**Q: Once Claude Mythos Preview flagged the authentication issue at Comcast, what did the engineers do with it?**

They checked it first and then fixed it. As Anthropic reported on October 6, 2026, Comcast engineers validated the finding against the running application and confirmed that the underlying security issue could be reached in practice. The team then traced the root cause, implemented remediation, and verified that the vulnerability had not been exploited before the fix. The issue was a critical authentication vulnerability in a public-facing Comcast platform that could have let an attacker bypass authentication controls. Comcast did this work as a participant in Anthropic's Project Glasswing.